A tool that displays Anthropic's messages about Safety Cases needs the text (`message`), the related cases (`case_ids`), the sort of message (`kind`), its time (`created_at`), and any deadline (`respond_by`, which is `null` when none exists). The beta Safety Cases API, part of the Compliance API, supplies these along with `organization_id` and an `id` like `rvn_01Jt5Yw2MnQx8VbK4zRcHd6F`. The file form, a Safety Notice file, has `schema_version` but no `type` or `organization_id`. In the API, the object's `type` is `compliance_review_notice`.